Whichever provider Claude Code connects to, an event-level idle watchdog is active by default and closes streaming connections that have stalled. Anyone who wants a different wait can set the timeout in milliseconds with `CLAUDE_STREAM_IDLE_TIMEOUT_MS`. Anyone who wants to force the watchdog itself off or on uses `CLAUDE_ENABLE_STREAM_WATCHDOG`, where `0` means force-disabled and `1` means force-enabled. This watchdog is not the only stall timer in Claude Code, since others operate beside it.

```bash
export CLAUDE_ENABLE_STREAM_WATCHDOG=1
export CLAUDE_STREAM_IDLE_TIMEOUT_MS="600000"
claude
```